**"Not in the search? Add by email address"**

**Not in the search? Add by email address** is an option on the Admins page of the Claude for Government tenant admin portal for adding a tenant administrator who has no account yet. It can be used until single sign-on is connected. Enter the person's address, which must be at a verified domain, and click **Add tenant admin**. Afterward, ask the new administrator to request an emailed sign-in link.